**Does defining an outcome only configure the session, or does it actually start the agent?**

It starts the agent. In Claude Managed Agents (beta, header `managed-agents-2026-04-01`), the `user.define_outcome` event carries a description of the result you want and the rubric for grading it, and the agent begins work immediately on receiving that event. No additional user message event is required to trigger anything. In practice, have the description and rubric in final form before sending, since the event is the starting signal. You may still send `user.message` events later to direct the work as it progresses, but they are optional.